**Q: Our MCP SDK repo already uses GitHub's built-in issue types. Do we still have to add labels saying what kind of issue each one is?**

No. A Model Context Protocol (MCP) SDK repository that uses GitHub's native issue types satisfies the type requirement without type labels. Repositories that don't use them pick one type label per issue:

| Label | Meaning |
| - | - |
| `bug` | Something isn't working |
| `enhancement` | Request for a new feature |
| `question` | Further information requested |

The exception covers the type requirement only. Status labels such as `needs repro` and priority labels such as `P0` are separate categories in the standard label set.